# Worked example: what a warm clone saves in four runner setups

A team runs Claude Code cloud sessions on self-hosted runners (public beta, Team and Enterprise plans) against a large repository, `acme/api`. The cold clone dominates startup, and there is a hard ceiling: if a clone or fetch takes over 30 minutes, the session fails to start. Their runners use `--base-dir /workspace` and no `checkout` hook, so each keeps one canonical clone at `<base-dir>/<repo-owner>/<repo>` for reuse across sessions. The team supplies its own clone at `/workspace/acme/api`, a pre-warmed checkout, and compares four setups.

**A. Full clone, `--capacity 1`.** The runner fetches the requested ref, downloading only commits the clone lacks. It then detaches `HEAD` and resets hard. With few changes, this is near-instant.

**B. Full clone, `--capacity 4`.** The fetch goes into the same clone, but each session gets a separate worktree checked out from it. The download is saved and the checkout is not.

**C. Full clone, `--use-anthropic-git-proxy`.** Before every session the runner sanitizes `.git/`, retaining the object store and shallow state and deleting the index. It fetches into the existing clone without recloning, yet each session begins with a full working-tree checkout. Submodule pre-warms aren't supported under this proxy.

**D. Clone built with `--depth`.** A session asks for a branch that forked before the clone's oldest commit, and that branch's whole history is downloaded. Setting `CLAUDE_RUNNER_FETCH_DEPTH` has no effect here, because the runner never passes `--depth` when fetching into a clone with an `origin` remote.

The team builds the clone without `--depth` (`--single-branch` is acceptable with or without) and chooses setup A, the only one of the four that skips both the large download and the full checkout.